**Q: Is there an official Claude plugin for Flutter work, or only community ones?**

There is an official one. The plugin is called Dart and Flutter, and the Claude plugin marketplace lists it as the official Claude plugin for Dart and Flutter. Adding it to Claude installs two things: a set of Flutter/Dart Skills and the Dart MCP server. Its listing describes the purpose as building "natively compiled, visually stunning applications for mobile, web, desktop, and embedded devices from a single codebase." The four targets named are therefore mobile, web, desktop and embedded devices, all served by one codebase.